**Q: Once our system lands in a low risk tier, the claude-for-legal assessment has no more obligations to look for, correct?**

A: That's mistaken. The `aia-generation` skill in the AI Governance plugin of Anthropic's claude-for-legal repository has Claude check each applicable regime for transparency obligations that apply regardless of tier. Its examples are disclosure that a user is interacting with AI, labeling of AI-generated content, and notice to people subject to automated decisions. A further check applies if the company is a builder providing a general-purpose or foundation model. In that case Claude also researches which provider-level obligations apply, such as technical documentation, training data transparency, copyright compliance and systemic-risk testing.